Reviewing a colleague's pull request, Fatima sees that a weather tool on their MCP server is supposed to display an interactive chart in Claude. The tool's handler never returns any HTML, and she asks how the chart could possibly get on screen.

Her colleague has built an MCP App, interactive UI that an MCP server renders inside a Claude conversation, and the host does the connecting. When a host that supports MCP Apps calls a tool, it takes three steps. It reads the tool's `_meta.ui.resourceUri` field, it fetches the resource named there, and it renders that resource's HTML in a sandboxed frame.

Fatima should therefore look in two places: the tool's config, for a `_meta: { ui: { resourceUri: ... } }` entry holding a `ui://` URI, and the registered resource with the same URI, which holds the chart's HTML. The tool's `content` text remains for hosts that don't render UI.